Priya builds internal tools for a freight forwarder. She wants Claude to work with uploaded shipping documents and to operate a carrier's website, but her team lead only approves features that have left beta for the document part. She needs to know which Python library version reflects that status.

The answer is version 0.124.0 of the Anthropic Python SDK, released on 2026-08-19. That release marked the Files API and the Skills API as generally available (GA), which meets her lead's condition for file handling. The same release added the computer use toolset and the browser use toolset, the ones relevant to operating a desktop or a website.

Priya pins 0.124.0 or later. The GA statement in that release covered the Files and Skills APIs; the two toolsets were reported as additions.